`/v1/organizations/workspaces/{workspace_id}/members` is the Admin API path for workspace membership in a Claude Console organization. A `POST` to it adds a member, and the per-user path beneath it changes a role or removes a member:

```
POST   /v1/organizations/workspaces/{workspace_id}/members
POST   /v1/organizations/workspaces/{workspace_id}/members/{user_id}
DELETE /v1/organizations/workspaces/{workspace_id}/members/{user_id}
```

Each of these changes who has access, which makes it a sensitive action. The default credential for all three is an access token with the `org:admin` scope.